**Decision guide: matching an agent's problem to a pattern from "Getting more out of the Claude Platform"**

Anthropic's Code with Claude session "Getting more out of the Claude Platform" covers five patterns for agents: prompt caching, tool search, programmatic tool calling, compaction and the advisor strategy. Anthropic says that together they can be applied to a developer's agents to get more from every token. The session's description assigns a stated purpose to four of the five, which lets a developer pick a starting point by the problem at hand.

**If the agent runs for a long time and its context needs to stay small,** look at tool search, programmatic tool calling and compaction. The session presents these three as the ways to "keep context lean for long-running agents."

**If the agent needs more intelligence and cost matters,** look at the advisor strategy. Anthropic's description recommends using it "for a cost-effective intelligence boost," so the claim covers both capability and cost.

**If both problems apply,** the two groups do not have to be treated as rivals. Anthropic presents the three context techniques and the advisor strategy, along with prompt caching, as members of a single set of patterns.

These pairings of purpose and technique are Anthropic's own, taken from its description of the session on claude.com.